Scaling AI instruction to millions of learners worldwide is the aim behind Claude Academy, Anthropic's set of educational tools for learning to use AI effectively. Anthropic laid out its reasons for the launch, along with the ways its own teaching and learning practices shaped the design, in a post dated August 20, 2026. That post is titled "Anthropic's approach to teaching and learning AI."